When agency staff have no administrator rights on their computers, Claude Desktop can still reach them, because a device management system can perform the installation with elevated rights. Intune, Configuration Manager, and Jamf are examples of such systems. The same tool distributes a configuration profile containing the bootstrap address, which directs the app to Claude for Government. This approach, meant for production rollouts of Claude for Government, is the fleet deployment option.